**The `claude_args` input**

`claude_args` is the input of the Claude Code Base Action (anthropics/claude-code-base-action) that carries Claude Code CLI flags. The README's examples use it to set the allowed tools, writing a single flag as a quoted string:

```yaml
claude_args: '--allowedTools "Bash(git:*),Read,Glob,Grep"'
```

When several flags are passed, those examples switch to a YAML `|` block and put one flag on each line:

```yaml
claude_args: |
  --allowedTools "Bash(git:*),Read,Glob,Grep"
  --max-turns 5
```